**The held-out test split in eval hill-climbing**

The held-out test split is the set of eval cases kept unread while hill-climbing a Claude-powered app, meaning the loop of running a fixed eval, reading failures, changing the codebase and running again. It is the only safeguard between a real improvement and an overfit one. The analyzer, which proposes each change, reads train transcripts only. Test transcripts stay closed, test-case content never informs a proposed change, and the headline score is computed on test.